Henrik maintains typed API bindings for a logistics company's internal tools. He is mapping out where per-tool settings for browser actions belong and needs the right type name for each mouse and tab tool, since one shared settings type would not match the API.

The Claude Messages API gives each browser tool its own config-override object, an object holding that tool's config overrides. For the left-button and tab-listing tools, the pairings are:

- `left_click`: `BrowserLeftClickConfig`
- `left_click_drag`: `BrowserLeftClickDragConfig`
- `left_mouse_down`: `BrowserLeftMouseDownConfig`
- `left_mouse_up`: `BrowserLeftMouseUpConfig`
- `list_tabs`: `BrowserListTabsConfig`

These config types are distinct from each tool's input type and tool use block type. For `left_click_drag`, for instance, Henrik needs three separate names: `BrowserLeftClickDragConfig` for overrides, `BrowserLeftClickDragInput` for the call's input, and `BrowserLeftClickDragToolUseBlock` for the call itself.